Required callback methods, error codes and API behavior are not the same across releases of the Zoom Meeting SDK for Windows, so the installed version should be confirmed when debugging. There are two places to find it: the file `SDK/x64/version.txt`, and the Details tab in the properties of `sdk.dll`. The number to compare against is v6.7.2.26830, the release targeted by the "Common Issues & Troubleshooting Checklist" that ships in the partner-built zoom-plugin of anthropics/knowledge-work-plugins.